A machine learning engineer is uneasy grading her chatbot by asking a model whether its own answers were good, and her users keep steering it to unrelated subjects. Rocket Money addressed both problems in Rowan, its Claude-based financial assistant. Chase Adams, VP of AI Engineering, told Anthropic that the team relies a lot on structured output. Because results come back in a structured form, they can run evals (tests of output quality) against deterministic results instead of asking a model to judge itself. For wandering conversations, the team built distinct classifier fall-throughs that catch off-topic requests early, so that, in Adams's words, "a conversation never drifts away from money." He gave both measures as the answer to how Rocket Money keeps accuracy high in a high-trust domain.